**Q: The backup is loaded into `_restored`, but a teammate just realized we never downloaded some Files API outputs. We're on Docker Compose with self-hosted Claude Managed Agents. Can we get the new release running again?**

Yes, provided you haven't swapped the databases yet. The swap is the later step that gives the restored database your current database's name. Until then, you can return to the new release.

In the old Compose directory, where you've been working, run:

```bash
docker compose down
```

Then move to the new Compose directory and run:

```bash
docker compose up --build -d
```

Files API outputs written after the backup have to be downloaded while the new release is running, so grab them before you restart the restore.